**Claude API credentials stay with the application**

A Claude API key or Claude API access token should not be handed to an agent on Claude Managed Agents (beta), and a vault does not change that. Sandbox code could use it to call the Claude API directly and do whatever the credential allows, such as starting or deleting sessions or using web search and web fetch. The agent's tool settings, approvals and budget do not apply to those calls. In a `limited` environment, they are possible only if `allowed_hosts` lets the sandbox reach `api.anthropic.com`.